**The colored dot on a Claude Code conversation tab**

The dot on a conversation tab's icon in the Claude Code VS Code extension tells you when to go back to that tab. It comes in two colors:

* **Blue**: Claude is waiting for your permission.
* **Orange**: Claude finished while the tab was hidden.

This is useful when several conversations are running at once, such as ones opened with **Claude Code: Open in New Tab**.